**Is passing `display_number` how Claude gets a screen?**

An older snippet of mine set `display_number`, so I figured that parameter handles display setup for `computer_toolset_20260801`.

**Answer:** No. The toolset entry rejects `display_number`, along with `display_width_px` and `display_height_px`, and the Claude API returns an `invalid_request_error` if you include them. The display is something you provide in your own environment, and it is the first step in implementing the computer use tool. You have two options: connect to a display that already exists, or create a virtual one, typically with Xvfb (X Virtual Framebuffer) or similar technology. Your action handlers then operate on that display, and Claude's coordinates are in the pixel space of the screenshots you return.